A skill or plugin that failed its scan (**Blocked**) or got no scan result (**Not reviewed**) in Claude Desktop on third-party (3P) can become usable without ever passing. This happens when the user uploads it again, or edits it in the case of a skill, at a time when the app isn't scanning. The condition is that skill scanning is off. Switching the feature off doesn't unblock anything by itself.